Relative coordinates describe a location from a Claude API response as fractions in [0, 1] of the resized image that Claude processed, so they aren't tied to one pixel grid. Multiply them by the width and height of whichever surface you act on. That can be the original image, a full-resolution scan, or a screen. On a HiDPI screen, where screenshot pixels differ from logical coordinates, also divide by the display scale factor.

```python
rel_x, rel_y = 0.5, 0.5
surface_w, surface_h = 1075, 1520  # original image, scan, or screen
print((rel_x * surface_w, rel_y * surface_h))
```